A new systems administrator at a publishing house has three jobs for a Claude Cowork launch on Claude Enterprise: company login, permissions by team, and hooking Claude up to Slack. Editors want Slack first, so he is tempted to start there.

The recommended sequence puts Slack last:

1. Set up single sign-on (SSO), which governs who can log in.
2. Configure role-based access controls (RBAC), which govern which Claude product surfaces people can use, including Claude Cowork.
3. Configure connectors, the links to tools such as Slack, Google Workspace and M365.

Connectors follow RBAC so that access controls are already set before connectors go live. Two switches also have to wait: he should neither enforce SSO nor migrate users to custom roles until SSO and RBAC are both fully configured.